**Where the 99.9% figure for the MCP Registry comes from**

Uptime of 99.9% or higher, backed by monitoring and alerting that run automatically, is what one Model Context Protocol (MCP) working group has set out to reach for the catalog of public MCP servers that it operates. That group is the MCP Registry Working Group, and the service is the official MCP Registry. The charter states two parts together in this success criterion: the availability number and the automation that watches the service and raises alerts.